A university's archive of Claude Enterprise cloud sessions shows doubled rows. The developer patched it by skipping any session whose timestamp matched the stored one, and now some transcripts lack their final messages.

Repeats are normal when polling the Compliance API's `GET /v1/compliance/apps/sessions/remote` with `order_by=updated_at`. Overlapping runs return a session more than once, and so can one run if the session is active during it. On each run:

1. Pass `next_page` back as `page` until it is `null`, with the same parameters on every page. The list follows new activity and ends when it reaches the present.
2. Deduplicate sessions on `id`, keeping the latest entry.
3. Fetch the transcript again from `GET /v1/compliance/apps/sessions/remote/{session_id}/messages`, even if `updated_at` has not changed.
4. Deduplicate its messages on `id`.

The skip rule should be removed, because `updated_at`, the latest transcript activity time, can trail the actual activity.